The environment key is not the worker's credential on every platform. In one setup, a self-hosted sandbox worker for Claude Managed Agents (beta) relies on Google Cloud credentials instead, and writing that worker is your job. It must also deliver each result from a custom tool (a tool implemented in your code) by sending a `user.custom_tool_result` event. That setup is Claude Models on Google Cloud (Anthropic managed).